**Q: When is it worth running the tools for Claude Managed Agents on my own machines and not in Anthropic's container?**

That option is a `self_hosted` environment, where your own worker executes the agent's tools. Three signals point to it:

- The tools must run on your own infrastructure.
- Secrets can't leave that infrastructure.
- The job needs binaries or data that the cloud container won't have.

An agent that depends on an in-house build tool and a dataset available only on your servers matches the third signal, for example.

When none of these apply, choose a `cloud` environment, in which Anthropic provisions a sandboxed container for each session and the agent's tools execute there. Simple jobs belong on `cloud`.